New customer wins is the only one of seven metrics reported weekly; revenue, EBITDA, EBITDA margin, net retention, employee turnover and cash conversion are all monthly. Ownership is split among four executives: the CFO has EBITDA, EBITDA margin and cash conversion, the CRO has new customer wins and net retention, the CEO has revenue and the CHRO has employee turnover. Each metric also carries a current value and a Year 1 target. This is the KPI dashboard template in value-creation-plan, a skill in Anthropic's anthropics/financial-services repository.